**Where a deployment's opening instruction is stored**

An instruction such as "Compile yesterday's orders into report.md." is attached to a deployment in the Claude Managed Agents beta as a user message event. The words go in a `text` block within `content`, and the event's type is `user.message`. On the deployment object, events like this are listed in the array named `initial_events`:

```json
{
  "initial_events": [
    {
      "content": [{"text": "Compile yesterday's orders into report.md.", "type": "text"}],
      "type": "user.message"
    }
  ]
}
```